**Every agent reports the same workspace name**

A bike-rental chain has several agents that call its booking system, and a developer hopes to write a different access rule for each shop. Each agent's proof of identity, however, shows the same tenant and workspace values.

In self-hosted Claude Managed Agents, where you run the server, its database and the sandboxes, this is expected. The proof is a workload authorization grant, and it identifies the agent, never a user. It holds the agent's ID, a tenant ID and a workspace ID. In the grant setup that Anthropic describes, those last two are always `default`, so they can't tell shops apart.

The grant also carries any scope and any authorization server tenant (`aud_tenant`) that are set on a `wag` vault credential. A rule that depends on which person started the session finds nothing in the grant to match.